**Q: We pin a default model on Bedrock. Can we override what Claude Code detects about its effort and thinking support, and rename it in the picker?**

Both are possible since Claude Code 2.1.84. That release added a family of environment variables with this pattern:

```
ANTHROPIC_DEFAULT_{OPUS,SONNET,HAIKU}_MODEL_SUPPORTS
```

They override effort/thinking capability detection for pinned default models on third-party providers, namely Bedrock, Vertex and Foundry. You choose `OPUS`, `SONNET` or `HAIKU` according to the default you have pinned.

For the label, the release added `_MODEL_NAME` and `_DESCRIPTION` variants, which customize how the model appears in the `/model` picker.